**Is reusing the Sealed Safety Data bucket for Transcripts supported on Claude Platform? Any catch on S3 versus Google Cloud Storage?**

Reuse is supported. In Enterprise Frontier Safeguards (EFS, in beta) on Claude Platform, the bucket under **Sealed Safety Data storage**, which holds encrypted prompts, responses, and model reasoning, can also go under **Safety Case and Transcript storage**, which receives Safety Cases and readable Transcripts. You can make that selection the first time you save, or come back and do it later.

Each bucket type has its own condition:

- **Amazon S3:** the bucket has to be one that can receive Transcripts and Safety Cases.
- **Google Cloud Storage:** you can select the same bucket only if the Data retention page shows that setting.

Selecting it brings both Transcripts and Safety Cases into the bucket.